**Q: I thought the Claude Agent SDK for TypeScript sends `session_writes_lost` any time the disk fills up. My run ended in an error and I never got one. Is that a bug?**

That is expected on version 0.3.319 and later. Version 0.3.317 added the `session_writes_lost` system message. It comes after the last result when a full disk or a disk quota kept the Claude Code CLI from saving the session transcript or `~/.claude.json`.

Version 0.3.319 then narrowed the rule so that the message is sent only when the CLI exits 0. A run that ends on an error result gets only the stderr line. To catch lost writes in both cases, watch the stream for `session_writes_lost` on clean exits and read stderr on failed runs.